A karaoke-lounge reservation team assumes that the certificate authorities bundled with the operating system will be trusted everywhere. It has just pointed a route at an `https://` MCP server and left the rest of the settings alone.

For the MCP tunnel proxy in MCP tunnels on Claude Platform (research preview), that assumption is wrong. Two fields govern trust for upstream TLS, and both start out inactive:

| Field | Effect | Default |
| --- | --- | --- |
| `upstream.tls.ca_file` | CA bundle for validating upstream TLS | None |
| `upstream.tls.include_system_cas` | Also trusts the system CA bundle | `false` |

With neither set, the proxy has no trust anchor for the upstream certificate. At least one is needed for `https://` routes, and both can be set together. The team sets `upstream.tls.include_system_cas` to `true` if the issuer is in the system bundle, or points `upstream.tls.ca_file` at a bundle containing the issuing CA.